**What is "AI Social Hub by MakeBox" in the Claude marketplace? I saw the name while browsing and couldn't tell what it does.**

AI Social Hub by MakeBox is a plugin in the Claude marketplace. According to its listing, it connects an authorized CRM location to Claude and covers five areas of work: social planning, contacts, conversations, calendars and deals. "Location" is the listing's word for the thing you connect on the MakeBox side, and it has to be one that is authorized. Someone who plans social posts and also tracks customers and deals in MakeBox would use this plugin to bring that work into Claude. The listing page has an "Add to Claude" button for installing it.